After each rehearsal, a theatre company's stage-management tool asks an ongoing Claude session what still needs fixing before opening night. The developer already traces the tool's end-of-rehearsal routine and wonders whether this session message can show up under it.

It can. Session calls in the Anthropic Python SDK, which live under the beta namespace `client.beta.sessions`, can run inside an application's own OpenTelemetry span, the trace record for one operation. Open the span with `tracer.start_as_current_span(...)` and send the event within the block:

```python
from opentelemetry import trace

tracer = trace.get_tracer("my-service")

with tracer.start_as_current_span("summarize_issues"):
    client.beta.sessions.events.send(
        session.id,
        events=[{"type": "user.message", "content": [{"type": "text", "text": "Summarize the open issues"}]}],
    )
```

Here `client` is an `Anthropic` client and `session` is the existing session. The event is a `user.message` with one text block. The tool's span contains the SDK span, which in turn contains the API span.